**Briefing: The GitKraken Plugin in the Claude Plugin Marketplace**

**Who makes it.** The GitKraken plugin for Claude comes from the team behind three other products: GitKraken Desktop, GitLens and the GitKraken CLI. The plugin's marketplace listing follows that attribution with the phrase "trusted by over 50 million developers." That figure is the listing's own claim about the team and its products, and it is not a count of the plugin's installs.

**What the listing says it changes.** According to the listing, the plugin lets Claude answer questions about a user's work from the real Git history and from issue trackers, the systems that hold a project's work items. The alternative that the listing describes is guessing from whichever file is currently open. Its wording is: "Instead of guessing from the currently open file, Claude can answer questions using your actual history and issue trackers."

**Where it works.** Five platforms are named as supported:

1. GitHub
2. GitLab
3. Azure DevOps
4. Bitbucket
5. Jira

**For a team considering it.** Two points can be checked directly against a team's own setup. The first is whether the team's repositories and trackers are hosted on GitHub, GitLab, Azure DevOps, Bitbucket or Jira. The second is whether the questions its developers want to ask Claude depend on history and tracked issues, since those records are what the listing says the GitKraken plugin draws on.